**How to answer Zoom's endpoint validation request**

Passing Zoom's webhook URL validation, which verifies an endpoint during setup, requires a specific response. According to the webhook verification reference in the partner-built Zoom plugin for Claude, the endpoint takes the token Zoom sent in `payload.plainToken` and hashes it with HMAC-SHA256, using the webhook secret token as the key and hex as the output encoding:

```javascript
crypto
  .createHmac('sha256', WEBHOOK_SECRET_TOKEN)
  .update(payload.plainToken)
  .digest('hex');
```

It then replies with JSON that has two fields. One repeats the unchanged token as `plainToken`, and the other carries the hash under the name `encryptedToken`.